**Closing and reopening add-ins after Claude label blocking is turned on**

Once an organization has turned on blocking of Microsoft Purview sensitivity labels, one step remains for people who use Claude in Word, Excel, PowerPoint, or Outlook: they close the add-in and open it again. The block in those add-ins starts only after that. Anthropic noted this requirement on November 18, 2026 for sensitivity label blocking, the best-effort Claude Enterprise public beta that keeps Claude from reading labeled Microsoft 365 files and email.